**Boilerplate for an empty `main.go`**

*Blank file, and I want to try Claude's tool runner in Go. My old notes list the SDK import path without any version suffix. What should the top of the program look like?*

The documented program for the Go tool runner (beta) uses paths that include `/v2`, and it imports two packages from the SDK. The client comes from `github.com/anthropics/anthropic-sdk-go/v2`, and the tool helpers come from the `toolrunner` package beneath it:

```go
import (
	"context"
	"fmt"
	"log"

	"github.com/anthropics/anthropic-sdk-go/v2"
	"github.com/anthropics/anthropic-sdk-go/v2/toolrunner"
)
```

The first two lines of `main` create the client and a context:

```go
client := anthropic.NewClient()
ctx := context.Background()
```

You then use `client` to create the runner, and you pass `ctx` when iterating over the runner's messages.